**Where expansion outruns regulatory preparation**

Entering a new country can bring localization, licensing or notice requirements. Moving into a regulated sector can demand contracts, controls and disclosures that the company has not yet built. A feature can also end up within reach of a regulated audience, children for example, while lacking the protections that the governing regime calls for. Anthropic's Product Counsel plugin (product-legal, in anthropics/claude-for-legal) gives these three situations as the common findings for the regulatory / sector-specific category of its launch review framework.